**I write my own HTTP client for the Claude API. Which beta value do I have to send to use the Managed Agents built-in tools? Is it `agent_toolset_20260401`?**

No, the required beta header is `managed-agents-2026-04-01`. The two strings are easy to mix up because both carry the same date, but they do different jobs. `agent_toolset_20260401` is what you put in the agent configuration to enable the full agent toolset, the built-in tools of Claude Managed Agents such as `bash`, `read`, `write` and `glob`. `managed-agents-2026-04-01` is the beta header that using this toolset requires. The toolset is in beta on every model, so the header is needed regardless of which model the agent uses.